The idle limit of an async tools loop on the Claude Messages API is how long the application keeps going after Claude ends its turn without calling a tool. Anthropic's Python example uses 1800 seconds; set yours longer than your slowest tool takes. The loop stores the response, waits up to the limit for a running call to finish, and sends the late results in a new request. It exits if none arrive.

```python
MAX_IDLE_SECONDS = 1800
if not calls:  # Claude ended its turn
    add_response(response.content)                  # your helper: store the response
    late_results = take_finished(MAX_IDLE_SECONDS)  # your helper: wait, collect final results
    if not late_results:
        return
    add_results(late_results)                       # your helper: add a user message
    continue
```